**Can a developer-role service account back an `org:admin` federation rule?**

*Short version: existing service account is `developer`, I want Admin API access through Workload Identity Federation.*

No. A federation rule that grants `org:admin` has to target a service account with `organization_role=admin`.

The `organization_role` of a service account is either `developer` or `admin`, and that value determines which OAuth scopes a rule targeting the account can grant. Since your account's role is `developer`, a rule pointing at it can't grant `org:admin`. Target a service account that has the `admin` role instead. That combination yields full Admin API access, such as organization members, invites, workspaces, and API keys, apart from a few requests.